At a franchise-training platform, workspace names were typed by hand over several years, so searching for "Bagel Barn" may not reveal every Claude Platform workspace tied to that departing franchisor. The developer needs a dependable link before removing the franchisor's record.

Each workspace has a `user_profile_id` field showing its attached user profile, the `uprof_` record for an end customer. List the workspaces with the Admin API, which needs admin access, read every page, and match the franchisor's ID against that field. On Claude Platform on AWS, repeat the listing in each AWS account and region you use. Each match blocks the profile's delete until it is archived, which is irreversible.

The field isn't reset afterward. Every archived workspace keeps showing the deleted ID in `user_profile_id`, and you can't clear it.